A homeowner in Chile finds a dark stain spreading across an outside wall and has no idea what caused it, what a fix costs, or whom to call. MaestrIA, the web app Benjamin Torralbo built for the Built with Opus 4.7 Claude Code hackathon, is designed for this case. She photographs the problem, describes it by voice or text, and shares her location. Claude streams its reasoning in real time, with animated bounding boxes over the photos marking what it is looking at. It then delivers a structured diagnosis: what's broken, the material, severity on a 1–5 scale, a project budget and a time estimate. The agent renders a map of nearby maestros, the skilled tradespeople, filtered by trade, while a second agent drafts a WhatsApp message for her to send.